Everything at a regional bus operator runs on AWS, and the new timetable checker must too. Its developer picked Claude Opus 4.5 and wants to tell it how many tokens to aim for when reasoning about connections.

That control is extended thinking, set through the Messages API as `thinking: {"type": "enabled"}` with `budget_tokens`. Of the three AWS routes to Claude, two list Claude Opus 4.5 as available for it: Amazon Bedrock (bedrock-runtime) and Claude Platform on AWS. The remaining Amazon Bedrock offering lists only Claude Haiku 4.5, so choosing it would mean changing the model for this feature.

On either suitable route, the budget must be at least 1,024 tokens and less than `max_tokens`. It is a target and not a cap, so Claude Opus 4.5 can stop well short of it. The setting is legacy, with adaptive thinking as its recommended alternative.